**Q: Our monorepo has CLAUDE.md files in lots of folders, and a few folders have only an AGENTS.md. Which ones does Code Review pick up on a pull request?**

A Code Review run in Claude Code reads the `CLAUDE.md` at your repository root, plus the `CLAUDE.md` files in the parent directories of each changed file. For example, when a pull request changes a file under `services/billing/`, the review reads the root file and any `CLAUDE.md` in `services/` or `services/billing/`.

Your `AGENTS.md` folders are fine. You can place an `AGENTS.md` in those same directories, whether or not a `CLAUDE.md` sits there, and Code Review reads it. Both kinds of file are meant for project-wide rules, which a review can flag when a change clearly breaks them.